A team migrating a podcast platform's codebase needs conditional plans: check each module, dig deeper only where checks fail, then merge the findings. Their agent can only submit a list of independent jobs, and they keep bolting special cases onto it.

They started from Claude Platform's orchestration mode example, in which the model delegates to parallel subagents through a Workflow tool. That tool takes only a flat list of subtask strings in its `subtasks` input.

A production harness typically moves to sandboxed orchestration scripts. The model emits a short orchestration program containing branching, loops and reduce steps (steps that combine many results), and the harness executes it inside an isolated interpreter. For the migration, a loop could cover the modules, a branch could select the failures, and a reduce step could merge the reports. The team builds this layer itself, since the example leaves it out.